Split metadata for an MCP tunnel in Claude Enterprise ends with having Claude read the edited OAuth documents, and the step depends on the MCP server's connector. If there is none, an Owner adds it with **Tunnel OAuth configuration** off. If the connector has that setting on, an Owner removes it and adds it again with the setting off, and members have to connect again. For any other connector, wait 5 minutes so that Claude reads the metadata again at the next sign-in.